Callers who aren't administrators of a self-hosted Claude Managed Agents deployment should come in through single sign-on, with their groups mapped to either `developer` or `user`. That mapping is how callers in one deployment are kept apart. One credential stays outside this arrangement, since it reaches all of the deployment's environments and is meant to remain with administrators: the server API key.